**Could a repo I clone turn on TLS termination in Claude Code's sandbox and slip in its own CA? And what wins if both IT and I configure it?**

A repository can do neither. The experimental `sandbox.network.tlsTerminate` setting, which makes the sandbox proxy terminate TLS to read HTTPS request contents, has user or managed scope. A repository therefore can't switch it on, and it can't provide a certificate authority.

When several honored sources set the key, Claude Code takes the value from whichever ranks highest:

1. Managed settings
2. The `--settings` flag
3. User settings (`~/.claude/settings.json`)

So if your organization deploys a value in managed settings, that value is used rather than yours.